`search-discovery`, a shopping agent skill in Anthropic's `anthropics/commerce-agents` repository, sets the shape of a shortlist. The agent shows three to six options in `present_products` and places the one it recommends first. Each pick carries a `reason`, which is to be one clause naming the customer's own constraint that the pick meets. When the options differ in a way that matters, the agent names that trade-off in the text of its reply.